A top-N ranking in the Claude organization Analytics API comes back in descending order by default, because naming a metric in `order_by` makes `desc` the default direction. Sorting on the endpoint's own sort column defaults to `asc`. Whichever direction is in effect governs the `order_by` field, or the endpoint's default sort field if no `order_by` is given. The type that expresses this choice between `"asc"` and `"desc"` is called `AnalyticsOrder`.